Accepting an Identity Assertion JWT Authorization Grant (ID-JAG) in MCP Enterprise-Managed Authorization is possible in server frameworks as well as in identity products. Two framework choices both carry pre-release labels. Beta support is in FastMCP from 4.0 onward. An experimental option called `enterpriseManagedAuthorization`, added in 0.7.0, provides it in the `workers-oauth-provider` library from Cloudflare.